**Q: I want the Python SDK tool runner to compact once input passes 100k tokens. Do I need a flag so it doesn't compact again on the summary message?**

No flag is needed. Create the Anthropic Python SDK runner with the `compact-2026-09-04` beta and check the usage of every yielded message:

```py
runner = client.beta.messages.tool_runner(
    max_tokens=1024,
    model="claude-sonnet-5-6",
    betas=["compact-2026-09-04"],
    tools=[search_docs],  # a @beta_tool function
    messages=[{"role": "user", "content": "Find every page that mentions rate limits."}],
)
for message in runner:
    if message.usage.input_tokens > 100_000:
        runner.compact_before_next_turn()
```

Compaction swaps the earlier messages for a summary, and the response carrying that summary passes through your loop too. A call to `compact_before_next_turn()` made while you are handling that compaction response has no effect, so a threshold check like this one doesn't trigger two compactions back to back.